**Q: One metric to watch on a Claude advisor pairing. Which?**

The consult rate: how often the executor (the model running the loop) calls the advisor. An advisor helps only when consulted.

In Anthropic's measurements, one pairing consulted often. Claude Opus 5.5 at `high` with a Claude Fable 5.1 advisor, on an internal agentic-coding benchmark, consulted about 1.4 times per attempt, and 4% of attempts received no advice. Claude Haiku 5.5 and Claude Sonnet 5.5 with a Claude Opus 5.5 advisor consulted on none of 198 GPQA Diamond questions and scored within run-to-run noise of the executor alone. Claude Opus 5.5 at `low` with a Claude Fable 5.1 advisor consulted on 1 of 300 Chartography tasks and scored lower than the executor alone.